After the API disables an Anthropic OpenTelemetry destination, the way to turn that destination back on is the Console or the API, because Terraform leaves this setting unchanged. Terraform can still report whether the destination is currently receiving deliveries, through a nested `enabled` or `disabled` value. That value is found in the `state` attribute of the `anthropic_telemetry_destination` data source in the `anthropics/anthropic` Terraform provider.